**Q: What's the flat fee per pull request for Claude's Code Review? I need a number for our budget.**

Reviews don't have a flat fee. Code Review for Claude Code, offered on Team and Enterprise plans, is billed based on token usage. Each review averages $15–25 in cost.

That range is an average, and the cost of a given review scales with three things: the size of the pull request, the complexity of the codebase, and how many issues require verification. Verification is the step in which candidate findings are checked against actual code behavior to filter out false positives. For budgeting, also account for the review trigger, because it determines how many reviews run on each pull request.